**Q: Some of our people have moved to the new version of projects, the beta one. Their projects don't seem to be in my Claude Enterprise audit log export. Do I need to look for new event names?**

New names aren't the issue; the export doesn't cover them. Audit log exports leave out the new version of projects (beta), and they also leave out changes to its setting.

Use the Compliance API activity feed to follow those projects. The feed records projects on the new version under the same events as classic projects, so you look for the project events that classic projects produce and don't need a separate set of names for the beta.